**Troubleshooting Claude Design: missing buttons, menus and features**

Claude Design builds prototypes from a conversation and places each screen on an artboard. The four entries below cover cases where something you expected isn't there.

**Symptom: you wanted a deck, but you have artboards and no Present button.**
Decks belong to a different kind of artifact, Claude Slides. Ask for slides or a deck. You don't need a new conversation, since Claude can turn a design into a deck in the same one.

**Symptom: the prototype doesn't respond to clicks.**
Press Play, which sits above the artboard. If the artboard has no Play button, ask Claude to make it clickable.

**Symptom: Claude Design isn't offered anywhere.**
On Team and Enterprise plans, an owner of the organization turns it on. The setting is under Organization settings > Artifacts, so take the request to an owner.

**Symptom: your design system is absent from the + > Design system menu.**
A design system keeps colors, type and components in one place in Claude. If you made yours in standalone Claude Design, at claude.ai/design, it has to be migrated before it shows in that menu. Start the migration from the Artifacts page.

**Where each fix happens**

| Problem | Fix is made in |
|---|---|
| No Present button | The conversation, by asking for slides or a deck |
| No response to clicks | Play above the artboard, or the conversation if Play is missing |
| Claude Design not offered (Team, Enterprise) | Organization settings > Artifacts, by an owner |
| Design system from claude.ai/design missing | The Artifacts page |